A cloud architect at a manufacturing company is planning how the assistant inside Excel, PowerPoint, Word and Outlook should connect to its model provider. His draft points the add-in at a custom address for Bedrock, and a colleague suggests another Bedrock option as a fallback.

He needs to check both against a stated limit. The Claude for Microsoft 365 add-in, whose settings admins manage in the Enterprise Admin Console, doesn't support Bedrock Mantle or custom Bedrock base URLs. A base URL is the root address that requests are sent to. Anthropic noted this in its changelog on November 20, 2026, in the entry that added Claude for Excel, PowerPoint, Word, and Outlook to the console in beta. The architect's custom base URL is ruled out for the add-in, and so is the fallback if it is Bedrock Mantle.